**Q: I run continuous improvement. Reading the supplier-quote-request skill, it looks like it makes no promise about faster supplier requalification. True? And what does it measure?**

True. The Claude for Manufacturing skill does not claim requalification lead time, saying "Samples, first article and PPAP take what they take."

Its two metrics are buyer hours per sourcing event and time from sourcing trigger to RFQ issued. The latter is the second segment of the escape-to-RFQ metric for Chain 5 (supplier-caused escape to alternate source), starting where the `root-cause-capa` segment ends. The timestamp `rfq_issued_at` goes into the skill's own sourcing record when the buyer says the package went out. It is not written back onto the supplier-caused flag, an inbound payload the skill consumes rather than writes.